**Q: Big-firm lawyer versus in-house counsel: different setup questions in product-legal?**

They are different. The `cold-start-interview` skill, which configures the product-legal plugin in Anthropic's anthropics/claude-for-legal repository, branches on the practice setting that the user selects. With a midsize or large-firm user, it tells Claude to ask about the approval chain, billing thresholds, and who signs off above the user. With an in-house user, it tells Claude to ask about the escalation matrix, who the GC/CLO (general counsel or chief legal officer) is, and when something goes to the business. Billing thresholds appear in the firm branch, while the GC/CLO question appears in the in-house branch.